A site reliability engineer is used to typing `/autocompact 200` in Claude Code to have conversations compacted at 200,000 tokens. When she moves the number into a container's environment, she copies `200` as it is, and Claude Code shows a warning.

The two places read numbers differently. In `CLAUDE_CODE_AUTO_COMPACT_WINDOW`, the environment variable for the auto-compact window (how full the context window gets before compaction), a number without a suffix counts as exactly that many tokens. `CLAUDE_CODE_AUTO_COMPACT_WINDOW=200` is therefore 200 tokens, while `/autocompact 200` is 200,000.

Writing out the full count works:

```bash
export CLAUDE_CODE_AUTO_COMPACT_WINDOW=200000
```

If the container has Claude Code v2.1.304 or later, the variable also understands `k` for thousands and `M` for millions, so `200k` or `1M` is valid there.